The Zocks Advisor Intelligence plugin, a Claude marketplace listing for financial advisors, includes seven skills:

- client-attrition-risk
- client-behavioral-profile
- client-journey
- held-away-radar
- household-review-pack
- next-best-action
- tax-opportunity-scan

Three of the names begin with "client", and the remaining four are named for held-away assets, the household review, the next action and the tax scan. All seven depend on the Zocks MCP connection and will not run without it.